Two weeks after a senior engineer left the company, Ravi notices that an automation the engineer set up has stopped. Nobody touched its configuration, but each call now ends in HTTP 400.

The body returned by the Claude API's Messages API (`POST /v1/messages`) explains why: `error.details.error_code` is `claude_code_key_creator_not_member`. This code appears when two conditions hold together. The API key belongs to the Claude Code workspace, and the user who created the key is no longer a member of the organization or of that workspace.

The second condition covers more than departures. A creator who stays in the organization but is no longer in the Claude Code workspace triggers the same code. Ravi should look at who created the key and at that person's membership, because the request content is not the cause.